**How to write a key runbook for a Claude workspace that uses CMEK**

This how-to is for teams that attach a customer-managed key (CMEK) to a workspace. A CMEK is a key in your own AWS KMS, Google Cloud KMS or Azure Key Vault that Anthropic uses to encrypt your data, and Enterprise Frontier Safeguards (beta) is one way to get access to it.

1. **Record who hears about a revoked or disabled key.** On Claude Platform, Anthropic's email usually goes to members of your organization who can manage encryption keys. List those people so the on-call engineer knows whom to ask.

2. **Adjust for your platform.** Claude Platform on AWS and Claude Models on Google Cloud (Anthropic managed) work differently: there, the email usually reaches the person who completed your organization's setup. Write down that person's name.

3. **Document routine rotation as a job with no Console step.** Rotating the key material inside the same key requires no edits in the Claude Console.

4. **Document replacement as a migration.** On Claude Platform, a key stays attached to its workspace permanently. Moving to a different key means creating a new workspace with that key and shifting your traffic to it.

5. **Keep steps 3 and 4 under separate headings.** A ticket that says "change the key" could mean either one. Ask the requester whether the goal is new material under the current key or another key altogether before any work begins.